A volunteer who runs a cycling club's website has received a patch from another member. It adds a route search box, a login page and file downloads. He worries that it could open a hole for attackers, and he wants to know which weaknesses a review would look for.

The code-review skill in Anthropic's Engineering plugin, from the repository anthropics/knowledge-work-plugins, reviews changes along four dimensions, and security is one of them. The security dimension covers:

- SQL injection, XSS and CSRF
- authentication and authorization flaws
- secrets or credentials in code
- insecure deserialization
- path traversal
- SSRF

The volunteer runs `/code-review` with the patch's file path or pull request URL. Because attackers are his main concern, he adds "Focus on security", the phrase that the skill gives as an example of narrowing a review.